**The minimum a Claude Code subagent's frontmatter must state**

Two pieces of information have to appear in the YAML block at the top of a Claude Code subagent file: an identifier for the subagent, and a statement of when Claude should hand work to it. Everything else, including `tools`, `model`, `maxTurns`, and `disallowedTools`, can be left out. The two mandatory fields are `name` and `description`.